A beta header is how a Claude API developer reaches experimental features and new model capabilities that aren't yet part of the standard API. Linked billing shows one in use. That Claude Platform OAuth feature, which bills usage in your product to a customer's Claude organization, is in beta and lists one required header, `user-profiles-billing-2026-10-01`. The requirement covers only requests that send the `billing_policy` field.